A project manager opens a repository that has adopted Anthropic's Claude Code Migration Kit. She wants to check costs, see any departures from the process, and confirm whether work has begun at all. The kit's `CLAUDE.md` says where to look.

The cost log is `migration/cost-log.tsv`, and every prompt writes one line to it per gate, the point where a phase stops for human sign-off. The deviation log is not a separate file; it is the Deviation log section of `migration/RULEBOOK.md`, written at gates. The report from Step 2, which stress-tests the rules, goes in `migration/stress-test/`.

If the migration artifact paths don't exist yet, the migration hasn't started. In that case `CLAUDE.md` tells Claude to run `prompts/00-feasibility.md` first and stop at its verdict.